Square said it is building agentic tools that watch sales, labor and inventory and "come back with real next steps, not just an answer, while keeping sellers in control." In its testimonial for Anthropic's article "Building commerce agents with Claude," Square named trust as the hardest part of that work and said Claude helps it meet a high standard.